Site foremen use a construction firm's web app to hold video walkthroughs over patchy networks. The app's maintainer wants to tell a call that is trying to come back from one that has actually ended.

The web Zoom Video SDK reports this through the `connection-change` event, whose payload has a `state` and a `reason`. The Session Join Pattern example in the Zoom plugin, a partner-built Claude plugin in Anthropic's knowledge-work-plugins repository, handles two states differently. On `'Closed'` it logs the reason and runs `cleanup()`, its own function that sets the stream variable to null. On `'Reconnecting'` it only logs the attempt and its reason, with no cleanup.

```javascript
client.on('connection-change', (payload) => {
  if (payload.state === 'Closed') {
    console.log('Disconnected. Reason:', payload.reason);
    cleanup();
  }
  if (payload.state === 'Reconnecting') {
    console.log('Reconnecting...', payload.reason);
  }
});
```